Finance asks the developer of a call-center transcript summarizer what moving the safety records into the company's own cloud bucket will cost, and whether throughput or output will shift enough to need retesting the budget.

The move in question is Enterprise Frontier Safeguards (EFS), the beta Zero Data Retention offering for eligible organizations that use Claude's most capable models. Anthropic charges nothing for it. API pricing stays the same, rate limits stay the same, and EFS doesn't change model behavior.

The cost that does appear comes from the cloud provider. Because the bucket that receives Sealed Safety Data (encrypted prompts, responses and model reasoning) is the company's own, the provider bills for that storage as usual, including reads, writes and data egress. The developer can leave the Anthropic line of the estimate alone and add a line for the bucket on the cloud bill.